A subagent in Claude Code runs its own loop inside an isolated execution context and hands back summarized results. That design suits context isolation, parallel tasks, and specialized workers. A research task shows the pattern: the subagent reads many files, yet returns only the key findings. The trigger for using one is a side task that floods your conversation with output you will not reference again.